**Requirements brief: a weekly spend report for Claude Platform on AWS**

*Goal.* Every Monday, a script reads the organization's usage and cost figures on Claude Platform on AWS and sends them to the engineering leads.

*Availability.* The script relies on the Usage and Cost Analytics API, which is part of the Admin API. Claude Platform on AWS exposes just four Admin API route groups: this one, workspaces, external keys and telemetry destinations.

*Permissions.* Usage and cost are authorized by separate AWS IAM actions in the `aws-external-anthropic` namespace, and the script needs both.

| Request | IAM action |
| --- | --- |
| `GET /v1/organizations/analytics/usage` | `ListAccountUsage` |
| `GET /v1/organizations/analytics/cost` | `ListAccountCost` |

*Logging.* CloudTrail records both requests as Data events. The `/v1/organizations` prefix does not decide the type: workspace routes share it and are Management events. The Claude Managed Agents routes are mixed as well. Sessions, environments with their work routes, and memory stores produce Data events, whereas vaults, vault credentials and webhooks produce Management events.

*Out of scope: other Admin API data.* Requests to add figures from an Admin API route outside the four groups cannot be met by widening the script's policy. A public API route with no IAM action mapped to it is not available on Claude Platform on AWS, and the gateway denies the request.

*Out of scope: changing workspaces.* The script reports and changes nothing. A lead who wants to archive a workspace after reading the report can do so in the AWS Console, or in the Claude Console with the Admin role. Both consoles also create and update workspaces.